**Tools in the Claude API**

A tool is a function that a developer defines and exposes to Claude, and tools are how Claude gets access to the developer's systems. The developer describes what the function does and which inputs it takes. Claude decides when to call it, but Claude does not execute it. The flow has three steps: Claude requests a tool call, the developer's code runs the function, and the result goes back to Claude, which continues from there.